An education developer, Samir, is building a tutoring server with the Model Context Protocol (MCP). One block of instructions isn't enough for him: he wants the session to open with a short back-and-forth, with turns from both sides. He assumed a server template could hold only a single message.

An MCP prompt, the pre-built template a server offers to clients, is not limited that way. The prompt function returns a list of messages, and those messages are sent directly to Claude. The simplest Python version holds one entry:

```python
return [
    base.UserMessage(prompt)
]
```

The list can also contain multiple user and assistant messages, which is how an author creates a more complex conversation flow. Samir can lay out his opening exchange as several entries in that list.